A support lead at a travel company oversees several mobile apps and senses that complaints rose last month. He needs numbers to compare with the month before and a ranked list of problems to hand to engineering, but only for three of the apps in the group he follows.

The `feedback-analysis` skill in the AppFollow AI Toolkit plugin, listed in the Claude marketplace, analyzes app or collection feedback over a time window. It produces KPIs with deltas against the previous window, trends in rating, volume and sentiment, anomaly callouts, and ranked top bugs and feature requests. The `/feedback-analysis` command builds this report for an app, a collection of apps, or a chosen subset of a collection's apps. The subset option matches his three apps, and the previous-window deltas give him the comparison with the earlier period.